**Q: Is the thread really necessary? I'd rather call my deploy function directly inside the `for event in stream` loop.**

Calling it inline would stop the loop until the deploy ends. A thread keeps the loop free to read more events, which is the point of async tools in Claude Managed Agents (beta, header `managed-agents-2026-04-01`). In Python, match the call by name, hand off `event.id` and `event.input`, then send your follow-up:

```python
for event in stream:
    match event.type:
        case "agent.custom_tool_use" if event.name == "deploy":
            threading.Thread(target=deploy, args=(event.id, event.input)).start()
            send_message("While that runs, draft the release note.")
```

Here `deploy` is your function that runs the tool and sends its `user.custom_tool_result`, and `send_message` is your helper that sends a `user.message`. This code doesn't check the call's permission outcome, so use it only with tools on `always_allow`.